The `limits.event_stream_idle_timeout` setting gives clients of self-hosted Claude Managed Agents more room before a quiet event stream is closed. It became relevant because releases after 0.16.0 started closing any stream that goes 10 minutes without an event, with no error to the client and possibly with the turn still in progress. Raise the value only as a bridge. The lasting fix is client code that reconnects and lists past events to pick up what it missed.